# Worked Example: An Owner Who Skipped Q2

This example follows the instructions that the tax-season-organizer skill, in Anthropic's small-business plugin, gives Claude for quarterly estimated tax. The scenario and dollar amounts are illustrative; the due dates are the skill's 2025 dates.

**Situation.** It is July 2025. The owner paid Q1, but no payment appears against Q2, which was due June 16, 2025. Q3 falls due September 15, 2025, and Q4 on January 15, 2026.

**The three parts.** For a missed quarter the skill prescribes naming what was missed, showing the catch-up apart from the going-forward amount, and passing the penalty question to the accountant. An output built that way could read:

> Q2 was due June 16 and I don't see a payment against it.
>
> Late (Q2): USD 5,000
> Next scheduled (Q3, due September 15, 2025): USD 5,000
>
> An underpayment penalty applies. Please take the amount to your accountant.

The missed payment appears with its date and amount, because the skill rules out vague warnings. The late figure and the next figure sit on separate lines, since each is its own decision for the owner.

**Dividing what is left.** The skill's remaining-quarters division covers only quarters still ahead, which in July means Q3 and Q4. If the same owner asked after January 15, 2026, no quarters would be left. Claude would then be instructed to say the balance is due with the return and to note the filing deadline.

**Closing the output.** The skill also requires the list of items the estimate excludes, such as state and local income taxes, in every output. Those items can meaningfully reduce the final tax number, and flagging them lets the accountant apply them.